After editing a few lists and watching a working agent appear, a developer named Yusuf wants to know where his settings go, because he plans to build something similar himself. He is in a Python breakout of the Agent SDK workshop (anthropics/agent-sdk-workshop), and the path is short:

```text
config.py → _shared/agent_base.py:_build_options() → ClaudeAgentOptions → SDK
```

The settings in his `config.py` pass to the `_build_options()` function in `_shared/agent_base.py`. That function produces the `ClaudeAgentOptions`, the options handed to the SDK.

Yusuf has met this design before. `_build_options()` follows the same pattern as `build_options()` in `01-guided-demo/agent.py`, from the workshop's guided demo. The demo is the flip-a-switch version, and the breakout function generalizes it into one that assembles an agent from components. Opening the two functions side by side shows him how.